**Where does csharp-ls live? I mean the server behind Claude Code's csharp-lsp plugin.**

The GitHub repository is razzmatazz/csharp-language-server. The README for csharp-lsp, the C# plugin in Anthropic's claude-plugins-official repository, links to it under More Information with the label "csharp-ls GitHub", at this address: https://github.com/razzmatazz/csharp-language-server.

Two repositories are therefore involved. The Claude Code plugin, csharp-lsp, is in the `/plugins` folder of anthropics/claude-plugins-official. The language server that you install, csharp-ls, has its home in razzmatazz/csharp-language-server, a repository whose name is longer than the `csharp-ls` package name used in the install commands.